At a farm cooperative, all outbound traffic from the crop-advice app passes through a gateway that allows only listed URL paths. Ngozi is adding a panel that shows growers which line of the planting guide supports a recommendation, and she needs to know which path to request.

The panel is a job for citations, the Claude API feature that ties claims in an answer to passages in a supplied document. Citations are used through the Messages API, and the applicable endpoint is `/v1/messages`. Ngozi turns the feature on inside the request body, on the document block:

```json
{
  "model": "claude-opus-5-6",
  "max_tokens": 1024,
  "messages": [
    {
      "role": "user",
      "content": [
        {
          "type": "document",
          "source": {
            "type": "text",
            "media_type": "text/plain",
            "data": "Sow peas in early spring. Thin seedlings after two weeks."
          },
          "title": "Planting Guide",
          "citations": {"enabled": true}
        },
        {"type": "text", "text": "When should I thin the seedlings?"}
      ]
    }
  ]
}
```

The `/v1/messages` response contains text blocks, and those with supported claims carry a `citations` list. Her gateway ticket names `/v1/messages`.